**Q: I keep seeing `makeColors` imported in Claude Code theme mods. What is it, and where does the file come from?**

`makeColors` is a function that builds a theme from a few hex colors, used in mods that recolor the Desktop app's Code tab. You get it by having Claude copy it out of its plugin-authoring skill. For a mod named `paper`, start a local session in the Code tab and enter:

```text
copy make-colors.js and make-colors.d.ts from your plugin-authoring skill into ~/.claude/skills/paper/hooks/
```

Then check that both `make-colors.js` and `make-colors.d.ts` are in that directory, since the mod's `register.js` imports the function from `./make-colors.js`. Color mods require Claude Code v2.1.324 or later in the Code tab.